Adding up Claude tokens key by key, the developer of a concert-ticketing assistant lands below the organization's total and can't find the missing share.

The remainder is probably usage that involved no key. For a Claude Console organization, the Usage and Cost Analytics API (beta, header `anthropic-beta: analytics-usage-cost-2026-08-24`) reports `api_key_id: null` for requests made without an API key. Examples are requests from the Claude Console, requests sent with a Workload Identity Federation token (a short-lived token used in place of a stored key), and Claude Code usage after a sign-in without an API key.

Grouping by both dimensions breaks that share down by identity:

```text
group_by[]=api_key_id&group_by[]=actor
```

`actor` is the identity a request is attributed to. For a Workload Identity Federation token, it is the service account that the token acts as. For Claude Code, it is the member who signed in.